**Is there a worked example of using Claude to hunt for memory bugs in C code?**

Yes. The Claude Cookbook tutorial "The vulnerability detection agent", published April 22, 2026, builds one in Python with the Claude Agent SDK and the model `claude-opus-4-7`. Its agent does three jobs: it threat-models a C target, searches the source for memory-safety bugs using built-in file tools, and triages what it finds into a structured report. You need Python fundamentals, including async/await, and enough C to read a 45-line file and recognize a `memcpy`. The tutorial includes a small C program with planted bugs to practice on. Before you aim the agent at any real target, you must have authorization to assess that code.